Marisol designs screens for a grocery delivery app. Her checkout redesign has been approved, and the engineers want a document to build from rather than a picture to squint at.

The `design-handoff` skill was written for this moment. It belongs to the design plugin in Anthropic's GitHub repository anthropics/knowledge-work-plugins, and it has Claude generate developer handoff specs from a design. Its description says to use it when a design is ready for engineering and needs a spec sheet covering layout, design tokens, component props, interaction states, responsive breakpoints, edge cases and animation details.

The plugin is primarily designed for Cowork, Anthropic's agentic desktop application, and also works in Claude Code. Marisol can install it with:

```bash
claude plugin marketplace add anthropics/knowledge-work-plugins
claude plugin install design@knowledge-work-plugins
```